**Why a server gets no permission requests from Claude Code**

If an MCP server never sees approval prompts from Claude Code, there are three conditions to check. From v2.1.234 onward, only a server registered as a channel for the session receives them, meaning the session opt-in and organization controls that govern message delivery also apply here. The user has to have opted the server in through `--channels` or the development flag. Finally, the server needs `claude/channel/permission` among its `experimental` capabilities, which is safe only when it authenticates senders. Together these conditions gate permission relay, part of the channels research preview, which Team and Enterprise organizations must explicitly enable.